**Q: Our Group Policy restricts PowerShell scripts, and I want a custom line above the message box in Claude Desktop on Windows. What are my options?**

The answer depends on how strict the execution policy is. Claude Desktop on third-party (3P) produces that line, called the status line, by running a program you install, and on Windows a `.ps1` script runs in Windows PowerShell.

* **Only signed scripts are allowed**: sign the `.ps1` script with a certificate that each device trusts. You also have to add that certificate to each device's Trusted Publishers store.
* **Scripts are turned off**: use a `.cmd` or `.exe` file in place of the `.ps1` script.

A `.ps1` script that an execution policy blocks ends with exit code 1. Any code other than 0 hides the status line, and the user sees no error.